**File transfer with MCP servers in Claude Desktop 3P: supported?**

It is supported for the HTTP servers. In Claude Desktop on third-party (3P), you can send files to the HTTP servers among your managed Model Context Protocol (MCP) servers, and you can save the files those servers return. Files therefore move in both directions: out to the server and back to you. The feature was announced with two qualifiers on the server, namely that it is one of your managed MCP servers and that it is an HTTP server.